Every Friday afternoon, a youth football league wants fixture reminders drafted automatically, with no volunteer pressing a button. The developer plans to run the job on a timer from the league's own agent server.

Scheduled deployments are the Claude Managed Agents feature to consider, and a self-hosted server puts extra limits on them compared with the hosted service. The limits fall into two groups. There are restrictions on what a scheduled deployment can use, so check the agent's requirements against them before relying on the schedule. Timing also isn't assured, because runs can be late or skipped.

For the league, that means leaving slack between the Friday run and the weekend matches, and checking that the reminders were produced instead of assuming that the run happened on time.